**Q: My signing keys are served from a box with a static public IP on port 8443. Can I point Claude's Workload Identity Federation at that address?**

Not as it stands, for two reasons: Anthropic accepts neither IP literals nor that port. Any URL that Anthropic connects to for Workload Identity Federation has to use the `https` scheme, port `443` (written out or left as the default), and a public DNS hostname that resolves to public IP addresses. The validated fields are `issuer_url`, `jwks.discovery_base`, and `jwks.url`, where JWKS stands for JSON Web Key Set, your provider's published keys.

Give the server a public hostname and serve the keys on 443. A URL that fails validation returns `400 invalid_request_error`, and the message starts with the offending field's name, as in `issuer_url: url must use https scheme`.